**Cached customer tokens after picking a new operator**

*Our stored customer access tokens haven't expired. Surely they keep billing after we select a different operator service account, since they belong to the customer?*

Don't count on them. In Linked billing, a Claude API beta, a customer's own OAuth access token counts as the app's operator service account, the account that bills your linked customers. Shortly after the operator changes, two kinds of request stop billing customers: those that carry a customer access token you already hold, and those made as the earlier service account.

Switch your back end to authenticate as the new operator, which must be a member of the app's default workspace, where requests with customers' tokens run. Then link again each customer whose tokens you use.